Rain has wrecked a building contractor's week. The roof inspection has to shift, a supplier meeting is cancelled, the paint order can wait, and he ticked off a permit to-do that is not actually finished. Everything sits in BusyCal on his Mac.

Existing items can be changed with the BusyCal plugin for Claude, which is listed in the Claude marketplace. Its tools, the named actions available to Claude, treat events and tasks separately:

- Events: `update_event`, `move_event`, `delete_event`
- Tasks: `update_task`, `defer_task`, `complete_task`, `uncomplete_task`, `delete_task`

For the contractor, `move_event` matches the inspection and `delete_event` matches the cancelled meeting. The paint order is a task to put off, which calls for `defer_task`, and `uncomplete_task` suits the permit that he marked done too early. Once the permit really is finished, `complete_task` applies.